`inferenceModels`, the model list for the Claude Desktop on 3P picker, takes each provider's exact model ID, and the form differs by provider. Vertex uses the publisher ID, such as `claude-sonnet-5`. Bedrock uses the inference-profile ID, such as `us.anthropic.claude-sonnet-5`. Foundry uses the deployment name. A gateway uses the ID that its `/v1/models` endpoint returns.

```json
["us.anthropic.claude-sonnet-5"]
```

That example is a one-model list for Bedrock.